Reading a Claude Managed Agents session's history takes time, and the session can keep producing events meanwhile. A stream delivers only events that occur after it opens, so a PHP client that reconnects should have the stream open already while it walks the history. Live events then collect in the stream's buffer. The cost is overlap: an event can be both in the listing and in the buffer, which is solved by comparing `$event->id` values and skipping the repeats. In the Claude PHP SDK this means calling `$client->beta->sessions->events->streamStream()` ahead of `$client->beta->sessions->events->list()`.